**Testing that typo underlines work in Claude Code**

Enter a deliberately misspelled word in the Claude Code prompt input and follow it with a space. The space matters, since a word still being typed isn't marked until you've moved beyond it. After a pause in your typing, words unknown to the dictionary of your checker program, whether aspell, hunspell, or ispell, get underlined. Seeing that underline tells you spell checking, enabled by the `spellcheck` setting, is on.